**Q: I set up Claude for Excel but don't see it in Outlook. Did I miss a step?**

Probably one. Using Claude in Microsoft 365 starts with installing the Claude add-in, and Claude for Outlook has its own listing, separate from the setup for Excel, PowerPoint and Word. The guide titled "Claude for Outlook" covers Outlook setup, while "Work across Excel, PowerPoint, and Word" covers setup and plan availability for the other three apps. If your IT team manages add-ins, check with them. Anyone starting from scratch can begin by installing the add-in for the Microsoft 365 app they use most.